**Full text of the coverage prompt for Claude Sonnet 5 code review**

The coverage prompt is recommended wording that asks Claude Sonnet 5 to report all code-review findings and to leave filtering to a later step. It also requests a confidence level and a severity estimate for every finding.

```text
Report every issue you find, including ones you are uncertain about or consider low-severity. Do not filter for importance or confidence at this stage - a separate verification step will do that. Your goal here is coverage: it is better to surface a finding that later gets filtered out than to silently drop a real bug. For each finding, include your confidence level and an estimated severity so a downstream filter can rank them.
```